Monday morning finds a sales and service manager at a garden-supply company facing several jobs in NetSuite: sorting problem orders, checking pricing rules, following up prospects and tidying help articles. She would like to know which part of her Claude setup is meant for customer-facing work like this.

The answer is `netsuite-suiteskills-customers-sales`, one of five skills in the NetSuite SuiteSkills plugin in the Claude marketplace. Its listing says to use it for Customers & Sales. The named items include Advanced Pricing Price Rule Review, Customer Service Order Triage, Customer Support Assistant, Knowledge Base Quality Assistant and Lead Management Assistant.

Her list lines up with those names. The orders fall under Customer Service Order Triage, the pricing rules under Advanced Pricing Price Rule Review, the prospects under Lead Management Assistant and the help articles under Knowledge Base Quality Assistant.